# Worked example: converting Vertex MDM keys to Claude Desktop JSON

An administrator has a Claude Desktop profile written with MDM keys, the flat names used in a plist or the registry. The team is moving to a local JSON file, so each Vertex key needs its nested equivalent.

The three Workforce Identity keys, all introduced in v1.10628.0 (2026-06-02), come first. The string `inferenceVertexWorkforceAudience` becomes `inference.credential.audience`. The string `inferenceVertexWorkforceUserProject`, which names the billing project, becomes `inference.credential.userProject`. The object `inferenceVertexWorkforceOidc` describes the OIDC identity provider (IdP) and becomes `inference.credential.oidc`.

The profile also sets `inferenceSessionLifetimeSec`, the integer for sign-in session lifetime from v1.14271.0 (2026-06-18). It lands one level higher, directly under `inference`.

```json
{
  "inference": {
    "sessionLifetimeSec": "<integer>",
    "credential": {
      "audience": "<string>",
      "userProject": "<string>",
      "oidc": {
        "issuer": "<string>",
        "authorizationUrl": "<string>",
        "tokenUrl": "<string>",
        "clientId": "<string>",
        "scopes": "<string>",
        "redirectPort": "<integer>"
      }
    }
  }
}
```

The placeholders show types. Inside `oidc`, `redirectPort` is an integer and the other five fields are strings, including `scopes`, despite its plural name.

Two other keys share the `credential` object. A profile that sets the Vertex OAuth login hint, `inferenceVertexOAuthLoginHint` from v1.12603.0 (2026-06-11), converts it to the string `inference.credential.loginHint`. A profile that sets `inferenceCredentialKind` converts it to `inference.credential.kind`. When v1.8555.0 (2026-05-21) introduced that enum, its values were `static`, `helper-script`, `interactive` and `vendor-profile`.